**What a thread starts with in new Claude projects (beta)**

*In the beta version of Claude projects, when Claude spins up a thread, what does that thread already know? Also, where do output files end up?*

A thread is one of the parallel pieces that Claude divides your work into, and what it begins with depends on its type. All threads begin with the project's instructions. Cloud threads get more: the project's files, its repositories, and its memory, in addition to the instructions.

For files, look in Context. It gathers both the files you add to the project and the files Claude produces. This behavior belongs to the new version of projects, which is in beta and rolling out in stages.